A Model Context Protocol (MCP) client that omits the `refresh_token` grant type, or that never requests the `offline_access` scope (the OpenID Connect convention for explicitly asking for a refresh token), is especially exposed to differences between Authorization Servers. While handling an authorization code grant, one server may issue refresh tokens differently from another, and the outcome can vary by client. SEP-2207, dated 2026-02-04, is the MCP proposal that recorded this inconsistency as part of its motivation. It preserves the accepted design only, so the live specification outranks it.